An incident-response agent queries metrics, logs and deploy history in a chain, with Claude reasoning between calls. After the team began clearing old reasoning to save space, cached reads on long incidents shrank sharply, though never to zero.

That pattern matches how prompt caching on the Claude API reacts to a thinking block that is dropped or cleared. Tools and the system prompt remain cached, which explains the reads that survive. Messages miss from the removed block on, so an early removal costs more of the history than a late one.

Reasoning between calls is interleaved thinking, which places thinking blocks between tool calls. With blocks spread through the loop, a strip or a drop can invalidate more of the cache. The team is trading context space against cache hits, since keeping blocks allows hits across a conversation.